**Job finished before Claude replied to my "running" result**

*I queued a `status: "running"` result for an async call, the work ended almost at once, and I appended the final result right behind it. The Claude Messages API says `each tool_use must have a single result`. Which one stays?*

Keep the final one. The error means that two results for one call have no Claude response between them. When the older of the pair is the call's first running result and the newer one is final, replace both with the newer result alone.

The opposite applies if the newer result is also running. In that case, leave the first running result in place, remove the newer one, and send its output after Claude's next response.